**Preserving search results between turns**

When an application sends the next request after Claude has searched for tools, the search results have to go back unedited as part of the message history. On Claude 4.5 and later models using the Claude API's tool search tool, those results list each discovered tool by name inside a nested object:

```json
{"type": "tool_search_tool_result", "tool_use_id": "srvtoolu_01ABC123", "content": {"type": "tool_search_tool_search_result", "tool_references": [{"type": "tool_reference", "tool_name": "get_weather"}]}}
```

The block to keep as is can be recognized by its outer type, `tool_search_tool_result`.